Every Monday, the same mistake shows up in a brewery's production planner. The agent, built on Claude Fable 5, assumes the small fermenter is free on weekends, a brewer corrects it, and the next run starts with no record of that correction. The developer has been pasting old corrections into the prompt by hand.

The better fix is to give the agent somewhere to write things down. Claude Fable 5 performs particularly well when it can record lessons from previous runs and reference them later. The storage does not need to be elaborate: a Markdown file that the agent can write to and read from is enough. With such a file in place, the fermenter correction can be saved once as a lesson and consulted at the start of later planning runs.